**Why are my uploaded plugin files being ignored?**

*My form field is called `files`, which seemed like the obvious name. I'm posting to `/v1/organizations/plugins/{plugin_id}/versions` for our Claude Enterprise org.*

The field name is the problem. The Claude Plugins API reads file parts named `files[]`, brackets included, and a part named plain `files` is not read. Rename every file part in your Create Plugin Version request. With cURL, the pattern is:

```bash
-F 'files[]=@SKILL.md;filename=skills/review-pr/SKILL.md'
```

Here `@SKILL.md` is the local file being sent, and `filename=` gives its path within the Plugin. Repeat `-F 'files[]=...'` once per file, or use one `files[]` part for a `.zip` or `.plugin` archive that contains everything.